**Q: I'm new to Zoom's SDKs and a bit confused. I read in the React Native docs that the Meeting SDK wrapper is based on the native Video SDK version. So I should match my versions against the Video SDK, right?**

The Zoom plugin for Claude advises otherwise. Its React Native Meeting SDK troubleshooting notes, in the anthropics/knowledge-work-plugins repository, do observe that crawled React Native docs include wording that the Meeting SDK wrapper is based on the native Video SDK version, so you read it correctly. The notes treat that sentence as a likely docs wording issue, though, and they say "likely" rather than stating it as certain.

Their advice is to align your implementation to the Meeting SDK package/version compatibility docs.